**Optional API features turned off after an error on a gateway or cloud**

When Claude Code runs behind a gateway or on Bedrock, Vertex or Foundry, it may switch off optional API features partway through a session. This follows a 400 error that came with no explanation and a single retry, a sequence introduced in version 2.1.347 on December 14, 2026. The features remain disabled until one command is run, which is `/clear`.